**Managed Agents event list: page size? pagination params?**

The endpoint is `GET /v1/sessions/{id}/events`, and it takes two query parameters: `limit`, which defaults to 1000, and `page`. A request for a smaller page looks like this:

```
GET /v1/sessions/{id}/events?limit=100
```

Claude Managed Agents serves this as an ordinary paginated GET, so the response comes back immediately. It is not a long-poll, meaning the server does not hold the request open to wait for a new event. To see later activity you call it again. For real-time delivery, the Server-Sent Events endpoint `GET /v1/sessions/{id}/events/stream` is the one that stays open.